The coordinator of a community garden asks for a volunteer sign-up site and wonders what gets decided before any code exists.

The frontend-design skill in Anthropic's claude-plugins-official repository tells Claude to work in two passes. The first is to brainstorm a short design plan from the client's brief, written as a compact token system with four parts:

- **Color:** the core base palette as 4–6 named hex values.
- **Type:** the typefaces and their roles.
- **Layout:** a layout concept, using one-sentence prose descriptions and ASCII wireframes to ideate and compare, with alignment guidance on whether content is left aligned, center aligned or justified.
- **Principles:** the high-level guidance for what makes this page unique.

The plan comes first because the skill has Claude review it against the brief, and revise any generic parts, before writing code.